**What `run_tools_eagerly` leaves unchanged**

`run_tools_eagerly` (TypeScript: `runToolsEagerly`) enables the tool runner's early start for the beta browser and computer toolsets in Anthropic's SDKs. It affects the moment a call can begin and nothing about how the toolset runs it. The URL policy, the file policy and `confirm` are still consulted before a call runs, although `confirm` may now be called while Claude's response is streaming. A toolset still executes one call at a time in Claude's written order, and a failure still halts its later calls in that turn.